**How far to trust `last_used_at` on a Claude Tag credential**

*Claude just made a call with my Bundle credential, yet `last_used_at` still shows an older time. On another credential it's empty. Is something broken?*

Both observations are expected in the Claude Tag API (beta, Claude Enterprise only). The `last_used_at` field is an RFC 3339 timestamp of when the credential was last used, but it can trail the most recent use. An older value right after a request doesn't prove that the credential was skipped.

The empty one is how the field looks before a credential's first use: JSON `null`. SDKs express that in their own way. Python and Rust give `None`, Ruby gives `nil`, Java gives `Optional.empty()`, and Go gives `time.Time{}`.